A click of the right mouse button in the Claude Messages API does not need a position. Without a `coordinate`, the button is clicked where the cursor currently rests; with one, it is clicked at that (x, y) pixel coordinate. The `computer` toolset provides this action as the `right_click` tool, and `ComputerRightClickInput` is the type that describes what the tool accepts.

```
name: "right_click"
input: ComputerRightClickInput
```